A solo developer has a Claude-powered recipe scaler and wants a first measurement of its quality before changing anything. He wonders how many files he has to produce before he can view a report.

For an eval built with `/claude-api build-eval`, the answer is two kinds of file, both written by the eval runner (the script that runs the app on each input and grades the output). A variant is one version of the app under test, with its own directory, and the report builder needs both kinds in every variant directory:

```
baseline/
  results.jsonl
  traces/
    <id>_rep<k>.json
```

`results.jsonl` has one row per case, and `traces/` has the conversation transcripts. Since his eval has only the `baseline` variant, that is the whole job. Files describing a change, such as `change.md` and `change.patch`, apply to non-baseline variants like `v1`.